Automatic grading of an agent's output, with feedback returned for another revision, is offered on Claude Platform through one listed API. The feature is named outcomes: a developer states what done looks like, a grader with its own context window checks the artifact against a rubric, and the agent keeps iterating. The API that supports it is Managed Agents. Its entry shows a status of Beta and model coverage of "All models."